**Checklist, please: reading Claude API code for slowness, what do I write down?**

Open the request-building code and the agent loop, and record answers to four questions:

1. What does each call send, and is it cached?
2. How many calls does one task make, and what happens between them?
3. What does the model write? Count thinking here as well as visible text.
4. What does the user see while waiting?

Each answer points toward a family of fixes. A long prompt read again on every call suggests prompt caching, and many calls in one loop suggest agent-loop changes. When thinking makes up most of the output, lower effort is a candidate. If someone watches an unstreamed response, consider streaming. This review is unbilled.